The receptionist bot at a veterinary clinic opens every request with about 600 tokens of scheduling rules. Its builder wonders whether instructions that brief are long enough for Claude to reuse between requests.

Claude prompt caching stores a prompt prefix for later requests, but only once the prompt reaches the model's minimum cacheable length. That minimum is 512 tokens on Claude Fable 5.2, 5.1 and 5, Claude Mythos 5.2, 5.1 and 5, Claude Opus 5.6, 5.5 and 5, Claude Sonnet 5.6 and 5.5, and Claude Haiku 5.5. A 600-token prefix qualifies on any of them once it is marked with `cache_control`. Other models need more; Claude Sonnet 5 requires 1,024 tokens.

The figure holds on the Claude API, Claude Platform on AWS, Claude Models on Google Cloud (Google managed) and Claude in Microsoft Foundry. Amazon Bedrock's minimums are in the Bedrock prompt caching documentation.